"What if it emails a customer the wrong amount, or charges a card before I've looked?" A caterer asks this before letting Claude near her billing. She likes the idea of help with invoices but wants the final say on anything that leaves the business.

BillingMart's MCP server, a plugin in the Claude marketplace, separates two kinds of action. Writes create drafts, so asking for an invoice for Saturday's wedding yields a draft. Actions that send communications or move money become requests for human approval in BillingMart. A request to send a message to a client or to take a payment therefore turns into something a person approves, and that approval happens in BillingMart itself. Both of the caterer's worries, the email and the charge, belong to the second kind.